When prompt caching should be off in Claude Code no matter which model handles a request, there is no need to set a variable for each model. One global switch covers them all, and it wins over any per-model caching setting. That switch is `DISABLE_PROMPT_CACHING` with the value `1`. Placing it under `env` in `~/.claude/settings.json` applies it every time `claude` runs:

```json
{
  "env": {
    "DISABLE_PROMPT_CACHING": "1"
  }
}
```